**`model` can change on a retry, but not to just any model**

Fallback credit (beta) lets a refused Claude request move to a different model, and `model` is one of the fields that a retry may change. The choice is limited to the fallback models permitted for that refusal. Picking one outside that set leaves the credit unapplied until the application switches to a permitted model, which it has to do before the 5 minutes run out. The outcome reason for this mistake is `invalid_target_model`.